**I'd like to tell Claude who wrote a document and when, but I don't want that background showing up as quoted evidence. Where does it go?**

Put it in the `context` field of the `document` block. With Claude API citations enabled, `context` carries information about the document that is passed to the model but is not cited from. The neighboring `title` field names the document and isn't used toward cited content either; citable text comes from `source`.

```json
{
  "type": "document",
  "source": {
    "type": "text",
    "media_type": "text/plain",
    "data": "Plain text content..."
  },
  "title": "Garden Club Handbook",
  "context": "Written by the club secretary, spring edition",
  "citations": { "enabled": true }
}
```

Both fields are optional. Because `title` is limited in length, `context` is the better home for metadata, whether as text or as stringified JSON.